To handle only the touchy moments, a neighborhood mediation chatbot asks for backup models on some turns of a conversation and not on others. Its conversations live in message threads on the Claude API.

Server-side fallback (beta) doesn't allow that mix within a thread. The `fallbacks` field has to be sent on every request of the thread or on none of them, so the developer makes the choice once per thread and applies it to each turn.

Two more behaviors affect the design. A turn written by a fallback model isn't stored in the thread, so the bot keeps its own copy of that reply if it wants a full transcript for the participants. The API might also skip a fallback model on a thread request, so the bot can't count on every listed model being tried.